Two Claude projects can behave differently even though neither developer configured search. One project's agent is able to look things up on the web, and the other project's requests are not. The first is a Managed Agents setup that added the agent toolset, where web search is on by default. The second calls the Messages API, where web search must be requested by adding a tool to the request's `tools`. The tool to add there is `web_search`.